**Claude sent a few status titles, then went quiet before the answer began. Users thought it froze. Was it stuck, and can I show something during that gap?**

The silence alone doesn't indicate a stall. Thinking titles, the beta status lines that the Messages API streams when `thinking.display` is `"titles"` and the `thinking-display-titles-2026-12-01` beta is sent, can stop arriving while Claude's reasoning is still going on. The last title doesn't mark the end of the thinking, so your app shouldn't report a hang just because no new one has appeared.

To fill the gap, add an estimated token count to the same stream. That gives your interface another progress signal to show after the titles have stopped.